**One minute to install, no write credentials**

A human should be able to install a proposed alert rule in less than a minute, which rules out prose descriptions and calls for monitor JSON, Terraform, PromQL or UI steps. Leaving the paste to a person also keeps "no write credentials to monitored systems" true without asterisks. Anthropic's oncall-kit makes this draft-then-human-installs arrangement its default, settled in the alert-rule format and install mode block of the `oncall-setup` skill's Interview phase.